Typing quickly between calls, an estimator isn't sure whether she dropped a digit from the labor rate. She wants one chance to look at the numbers before they are saved.

The `onboarding` skill in the Claude for Manufacturing plugin gives exactly one. It tells Claude to show commercial rates back once, in the approval draft's own section, headed "Commercial rates — internal, check these before you say yes," so that a typo can be caught. The values appear nowhere else in the conversation. Nothing is written until she says yes, and under Step 11 that yes must be explicit and given in a later turn with the draft on the screen. After the write, Claude is told to confirm the rates by name, not value, so the approval draft is the place to check her digits.